**Workspace settings updated.** is what the Claude Console shows once a customer-managed encryption key (CMEK), such as an AWS KMS key, has been attached to a Claude Platform workspace. To reach it, pick the workspace in the dropdown menu at the top of the Data retention page, select the key under **Encryption key**, and click **Save**. Then tick the checkbox stating that you have read the CMEK documentation and click **Confirm**. The attachment can't be undone.